**Removed versus retained: comparing the two sides of an 8D redaction in Claude for Manufacturing**

The root-cause-capa skill in Anthropic's Claude for Manufacturing plugin prepares a customer version of an internal 8D, the report that documents a quality problem, its root cause and its corrective actions. The skill defines both what leaves the document and what has to stay in it.

| Removed from the customer version | Kept for the customer |
|---|---|
| Cost | The requirement that was violated |
| Other customers | The condition found, with its measurements |
| Internal process detail | The affected quantity, and the containment across the locations that touch the customer |
| Supplier identity | The root cause, with its confidence |
| Personnel | The corrective and preventive actions |
| Other findings, meaning unrelated NCRs (nonconformance reports) surfaced by the history search | The dates |

The right-hand column exists because the skill holds that redaction is not summarisation. Sanding off whatever is uncomfortable, it warns, yields a document that says nothing and satisfies no one.

Two cases show where the line falls. Operator and technician names are removed by default. The customer needs to learn that a work-instruction gap existed and has been closed, and has no need for the name of the person on shift. Once a name is in a document that leaves the building, nobody controls where it goes.

A recurrence goes the other way and stays. When the problem has happened before and the previous fix did not hold, the skill says the customer is entitled to know. It classes deleting that history as misrepresentation, not redaction, and describes it as the thing that ends a supplier relationship when it comes out later.